**Q: We have a claude.ai organization and run all our Claude traffic through a cloud provider. I assume I register the Sign in with Claude OAuth app in one of those?**

Neither will do. An OAuth app for signing in with Claude (beta) is created in a Claude Console organization, which is different from a claude.ai organization. That Console organization has to be on the first-party Claude API, at `api.anthropic.com`.

Since your team uses Claude only through a cloud platform, create a separate organization on the Claude API to hold the app. Whoever creates the app also needs the Admin role in that organization, so check your role before opening the Console's OAuth apps page.